Clicking a point on Claude's grant options chart in a Claude.ai chat opens that grant's full profile. The chart stays where it is and Claude expands the profile beneath it. This works for any point on the chart. The same detail can be requested in words, as in: "The NSF CAREER dot — open it up. Deadline, page limits, what makes an application competitive."